**I maintain a custom integration against our Fulfil account. Am I right that Claude's Fulfil connector gives it the API documentation, so it could help me debug?**

That's correct. According to Fulfil's listing in the Claude marketplace, the connector supplies Claude with model schemas and with docs for both the REST and JSON-RPC APIs. With those, Claude can help write integrations and debug them against your own Fulfil instance. Among the connector's tools are `list_models`, `get_model_schema`, `get_model_rest_api_docs` and `get_model_jsonrpc_api_docs`. Fulfil is an ERP for growing e-commerce brands, and integration work is one of several uses of its connector.